**A complete code file needs planning, and only one draft**

Writing a full code file twice, once in reasoning and once in the reply, makes a turn twice as long and the file no better. The same holds for big tables, datasets and documents with many sections. At `xhigh` or `max` effort, Claude Fable 5.1's reasoning is better spent grasping what was asked, verifying inputs, and fixing structure and hard choices. Anthropic's long-output note, added at the end of the user message, gives that direction and finishes with this line:

```text
Usually it is not needed to draft an output multiple times.
```